Morningstar Credit Analytics, the Morningstar connector for Claude, includes ten tools whose names begin with "Deal." They are `DealSearch`, `DealDetail`, `DealLoans`, `DealBonds`, `DealTopLoansSummary`, `DealLossForecast`, `DealCommentary`, `DealNoteworthyMetrics`, `DealBreakdowns` and `DealSurveillanceDashboardUi`. These deal-level tools come first in the tool list on the connector's Claude marketplace page.